A mentoring app at a landscaping franchise should answer questions like "what did these two apprentices do in Claude last week?" Its developer is sketching which narrowing can happen on the server.

The Compliance API Activity Feed (`GET https://api.anthropic.com/v1/compliance/activities`) filters four ways:

- Actor, meaning who or what performed the activity: `actor_ids[]`.
- Time: `created_at.gte`, `created_at.gt`, `created_at.lte`, and `created_at.lt`.
- Activity type: `activity_types[]`, chosen from hundreds of distinct types such as `claude_chat_created`.
- Organization: `organization_ids[]`.

Parameters with array brackets are passed once for each value. Two apprentices therefore mean `actor_ids[]=...` appears twice, next to a `created_at.gte` and a `created_at.lt` that bound the week.

The organization filter has a side effect worth noting before it is added: a request that uses `organization_ids[]` does not return activities that belong to an account.